**Can a key be held while pointing in browser use?**

During a click, yes; as part of a plain hover call, no. Claude's browser use tool lets a chord like `"ctrl+shift"` stay pressed through a left, right, middle, double or triple click, whether the click is aimed at a coordinate or at an element reference. In `browser_toolset_20260801` that chord goes in `modifiers` on `left_click`, `right_click`, `middle_click`, `double_click` or `triple_click`. Moving over something without clicking is `hover`, which aims through the same `Target` shape but lacks the input.